When `REDIS_URL` is unset, the Zoom plugin's Server-to-Server OAuth caching example points its Redis client at the placeholder `redis://YOUR_REDIS_HOST:6379`; when it is set, that value wins. Connection trouble is printed with the prefix "Redis error:", and a successful connection prints "Connected to Redis". The client is created with `redis.createClient` and exported from one module:

```javascript
const client = redis.createClient({
  url: process.env.REDIS_URL || 'redis://YOUR_REDIS_HOST:6379'
});
```

That module is `configs/redis.js` in "S2S OAuth with Redis Caching (Production Pattern)".